**A balance that stays but can't be spent**

After a paid Claude plan ends, an account may still hold a purchased balance that its owner is unable to use. That balance consists of usage credits, which work only while a paid plan is active. Ending a Pro, Max, or Ultra subscription neither removes these credits from the account nor returns the money paid for them. Because the plan continues to the end of the current billing period, they can still be spent until then.